While setting up a chat analytics agent, a data steward notices that one of the carefully curated customer tables includes an email address column. The table is useful, and she would prefer not to remove it from the agent entirely.

Anthropic's data team notes that governed data isn't automatically safe from PII (personally identifiable information), and it classifies PII at the column level. Its data catalog has column-level lineage, recording each column's origin and downstream flow. When new columns land, Claude scans them and flags likely PII candidates for review. A human then applies the classification in the column's metadata, and lineage carries the label to derived tables. The service account that Claude Tag uses for Anthropic's Slack agent holds no PII clearance, so the warehouse's column-level access controls let it query a table while the PII columns remain unreadable.